**Q: We buy software from vendors and we also sell our own product, so our contracts run both ways. How does the escalation skill in the Commercial Counsel Plugin tell them apart?**

Before matching anything to the escalation matrix, the escalation-flagger skill in anthropics/claude-for-legal has Claude work out which side your company is on for the contract in question. The test is the counterparty's role. A vendor or supplier providing goods or services puts you on the purchasing side. A customer buying your product or service puts you on the sales side.

The skill describes this as usually obvious. When it isn't, the skill tells Claude to ask which side applies.